**Case history: a mistyped domain on a Docker Compose MCP tunnel**

*What happened.* A team installed a Claude Enterprise MCP tunnel with Docker Compose and mistyped the tunnel domain. The tunnel ID was right. The setup component kept both values from its first run, and since it can't verify a domain, it didn't catch the typo. A troubleshooting fix later pointed the team to the procedure for correcting a stored domain or ID.

*Eligibility.* The team first looked for signs of a research preview tunnel on the tunnel's page in claude.ai: a **Beta** badge, a **Beta token**, or the absence of a **Connect tokens** section. None applied. Had one applied, the procedure would have been usable only on release 3.0.0 or later, and an older release would have meant upgrading from research preview or contacting the Anthropic account team.

*Sequence.* The procedure has three stages that run in order: edit the wrong values and hold off on deploying, get credentials for the correct tunnel if they're needed, then deploy.

*Stage one.* An Owner read the right domain from the correct tunnel's page. The operator changed `TUNNEL_DOMAIN` in the `.env` file on the install's first host and left `TUNNEL_ID`, the variable for a wrong ID, as it was. Nothing was deployed. The operator worked in the deployment directory, where Docker Compose correction commands run unless a step names another place.

*Stage two.* This stage was skipped. A domain-only error needs no new credentials, so nobody requested a connect token or a setup token.

*Stage three.* The operator followed the deployment steps for the install's type of server certificate, then tested the tunnel with a tool call.